# Worked Example: Three Pauses in an Outreach Batch

The outreach-composer skill in Anthropic's Small Business plugin directs Claude to stop and ask the business owner a question at several points. These three exchanges come from the skill's gotchas file and show the intended wording.

**1. Some contacts have only a phone number.** The owner says, "Write all 12," but three contacts lack an email address. The skill forbids drafting email for them, since the message could never be sent. It also forbids guessing an address to make the batch look complete, because invented or pattern-guessed addresses get a sending domain flagged. Claude offers two alternatives:

```
3 of these have a phone number and no email. I'm not drafting email for
them. Two options:

  · A call script — same opener, same reason for reaching out, built to say
  · Send them back to lead-finder to look for an address first

Which?
```

**2. Some addresses are inferred.** An inferred address was guessed from a pattern and has not been verified. Claude is told to count these, recommend confirming them, explain the risk and hand over the decision, because the owner cannot be expected to know the danger:

```
⚠ 3 of 12 contacts are inferred, not verified. Recommend confirming those
first — bounces at volume hurt your sending domain for months, including your
customer mail.

Approve all 12, or just the 9 verified?
```

**3. A sequence is ready to queue.** Approval is required per batch and per stage. Claude states what will happen and waits for a yes:

```
4 messages to Dana Whitfield over 21 days, from ray@okonkwomechanical.com.
Queue it?
```

If the owner earlier said "yes, looks good" about message one, that does not approve messages two through four. Email goes out under the owner's name with no undo, and a wrong send can cost a relationship built over years.